**Environment inspection in Claude agents**

Environment inspection is the practice of letting Claude observe its surroundings so that it understands what its actions did. Claude operates blindly on its own: taking an action does not tell it what resulted. An agent built on Claude therefore needs a way to look at the environment, such as a screenshot returned after a click or the contents of a file read before an edit. Because Claude depends on these observations to understand outcomes, environment inspection is crucial to building effective AI agents.